**`managed.policies`**

`managed.policies` holds the Claude apps gateway's managed settings policies. Each policy has a `match`, such as `{ groups: [contractors] }` or `{}` for the catch-all, and a `cli` block with keys such as `availableModels`, `permissions` and `env`. Within `permissions`, `allow` auto-approves the tools it lists and doesn't block the others. Restricting a tool takes a `deny` rule.

```yaml
managed:
  policies:
    - match: { groups: [contractors] }
      cli:
        availableModels: [claude-haiku-4-5]
        permissions: { allow: [Read, Grep] }
    - match: {}
      cli:
        permissions:
          allow: [Read, Grep, Edit]
          deny: ["WebFetch"]
        env: { HTTP_PROXY: http://proxy.example.com:8080 }
```